# Restoring Remote Control after the desktop app or IDE signs out

To get Remote Control back after the Claude desktop app or an IDE hosting a Claude Code session has signed out, sign in to that same app and then re-enable Remote Control there. The sign-in belongs in the app because a hosted session gets its login token from it rather than from `/login`. Claude Code reports this situation with the following message:

```text
Remote Control stopped — the app running this session is signed out of Claude. Sign in there, then turn Remote Control back on
```